**`$env:CLAUDE_CONFIG_DIR` in PowerShell for a clean Claude Code session**

`$env:CLAUDE_CONFIG_DIR` sets the directory that Claude Code uses in place of `~/.claude`. To start a clean session in PowerShell, move into an empty directory and run:

```powershell
$env:CLAUDE_CONFIG_DIR = "$HOME/claude-clean/config"
claude --setting-sources user
```

The `--setting-sources user` flag turns off project configuration, though managed settings still apply. The variable stays set for the rest of that PowerShell session, so later `claude` launches in the same window keep using the clean directory. Run `Remove-Item Env:CLAUDE_CONFIG_DIR` before the next launch to return to your usual directory.